**`BetaToolRunner` compared with a manual loop**

`BetaToolRunner` runs the tool use conversation loop automatically for Go programs that call the Claude API, and that is why it is recommended over a manual loop. The Anthropic Go SDK provides it as a beta feature via the `toolrunner` package:

```go
import "github.com/anthropics/anthropic-sdk-go/v2/toolrunner"
```

A manual loop remains the fit when a tool call needs a person's approval first, or when the application wants custom logging or conditional execution.